**Early backgrounding for a background subagent's commands in Claude Code**

A foreground command in Claude Code can move to the background when its timeout is reached, and one case can move sooner. In an interactive session, a command run by a background subagent (an agent with its own context window working in the background) may be moved at the 3-minute mark, ahead of its timeout. You can recognize this case from the result, which includes `Command was moved to the background (ID: <id>) after running for 180s`.